A platform engineer is sketching on a whiteboard how an automated reviewer could get better from what people say about its work. He needs to decide what parts the design has and where the actual job instructions should live.

Warp's self-improving agent architecture, described on claude.com on August 26, 2026, has two skills with human feedback in between. A skill is a file-based encoding of knowledge that keeps instructions out of the raw prompt; Warp founder Zach Lloyd describes it as something the agent can simply look up while doing its job. The first is the inner skill, also called the base skill, which holds the functional domain knowledge and instructions. When a PR is opened, for example, Warp's code agent executes using the base skill and context to produce its review. The second is the outer skill, or improver, which refines the base skill.